**Thumbs up / thumbs down feedback on Claude Team and Enterprise plans**

Members of an organization on a Claude Team or Enterprise plan can send feedback with a thumbs up or a thumbs down. That feedback is submitted to Anthropic. Whether members have this ability is something the organization can manage, and the control for it is a setting named "Rate chats".

Two roles manage the setting: the Primary Owner and the Owner. A person who holds either role on a Team or Enterprise plan can decide whether the people in the organization are able to rate with thumbs up or thumbs down and so pass feedback to Anthropic.

The scope of "Rate chats" is the organization. A Primary Owner or Owner changes it for the organization, and the thing it governs is the members' ability to submit feedback. Three parties are therefore involved, each with a distinct part:

- The Primary Owner or Owner manages the "Rate chats" setting.
- The organization's members are the people whose ability to give thumbs up / thumbs down feedback depends on that setting.
- Anthropic is the recipient of the feedback that members submit.

The name of the setting does not include the word "feedback", so an Owner who wants to manage user feedback on a Team or Enterprise plan should look for the label "Rate chats".